A chart in a nonprofit's program spending dashboard shows Claude costs a hundred times too high, plus one bar without a label. The developer had assumed dollars and expected only rows for named programs.

Both symptoms follow from the shape of a Usage and Cost Analytics API cost report grouped by `tags.claude_apps[cost_code]`, the grouping that counts chat and session tags along with claude.ai projects. Amounts are in cents. The response has one row for each tag value that has usage or cost, plus one row for usage with no value, which explains the unlabeled bar. A row's `group` holds its value:

```json
{ "tags": { "claude_apps": { "cost_code": "CC-4410" } } }
```

The dashboard should divide amounts by 100 to display dollars and give the no-value row a label of its own. These reports are in beta for eligible Claude Enterprise organizations.